**Q: `claude plugin validate` warns about the `CLAUDE.md` inside a claude-for-legal plugin folder. How do I make the warning go away?**

Leave it, because the warning is expected. In anthropics/claude-for-legal, each `<plugin>/CLAUDE.md` is a practice-profile template rather than project context, and it is not loaded as project context when the plugin is installed. That is what the validator is flagging. The template is used by the `cold-start-interview` skill, which copies it onto the user's machine at this path:

```
~/.claude/plugins/config/claude-for-legal/<plugin>/CLAUDE.md
```

The repository's contributor guide, the root CLAUDE.md, specifically says not to "fix" the warning by moving the template's content into a skill.